**Is `effort` a top-level field when creating a Managed Agents agent?**

*I put it next to `model` in my create request, on a guess.*

Move it down one level. Claude Managed Agents treats the effort level as part of the agent's model configuration, so `effort` belongs inside the `model` object of the create-agent request. It is a property of `model`, and placing it beside `model` is the wrong shape.

Support for this setting was announced on July 22, 2026, when it became possible to set an `effort` level on an agent's model configuration. The Effort levels reference for the Claude Platform describes what each level does, which helps when choosing one for your agent.